Legacy and Deprecated sound alike, but Anthropic uses them for separate stages in the lifecycle of a Claude model. Legacy means that the model will no longer receive updates and might be deprecated in the future, so deprecation is a possibility rather than something that has happened. Deprecated is the stage in which the model remains functional but is no longer recommended, and in which Anthropic provides a recommended replacement and assigns a retirement date.